**Where do GitLab's Claude-powered agents run?**

Inside your own GitLab environment, according to GitLab's listing on the Claude Marketplace. After describing GitLab Duo Agent Platform, which orchestrates Claude-powered AI agents, and GitLab Orbit, which keeps those agents grounded in repo data, dependencies and project context, the listing states: "Everything runs inside your GitLab environment, against your code and your controls." The sentence makes three points. The location is the customer's GitLab environment, the material the agents work against is the customer's code, and the controls that apply are the customer's own. This is the listing's statement about the offering.